**Q: I put `cacheTtl: 1h` right under `description` in my Claude Code subagent and nothing changed. What did I get wrong?**

The key is in the wrong place. `cacheTtl`, which chooses the prompt cache lifetime for a subagent's requests, belongs inside the `experimental` map and not at the frontmatter's top level:

```yaml
---
name: repo-auditor
description: Audits a large repository and reports what it finds
experimental:
  cacheTtl: 1h
---
```

If it still has no effect, check these conditions. You need Claude Code v2.1.248 or later. Only `5m` and `1h` count, and any other value is ignored. Claude Code also disregards `1h` while your Claude subscription is using usage credits, and it reads this field from subagent files only.